An internal dashboard at a travel company has a button for removing vaults that the team's agents no longer need. Kwame, who builds it in a typed language, wants to declare the shape of what comes back so the screen can show a proper "removed" message instead of dumping raw text.

The button calls the Claude API's beta Delete a Vault endpoint, `DELETE /v1/vaults/{vault_id}`. Its response is a `BetaManagedAgentsDeletedVault` object, which serves as confirmation that the vault was deleted. The object has three fields:

- `type`, whose value is `"vault_deleted"`
- `vault_id`, a string with the deleted vault's unique ID
- `id`, a string that is deprecated and always holds the same value as `vault_id`

Kwame models all three, marks `id` as deprecated in his own type definition, and builds the dashboard message from `vault_id`.